**What a successful membership lookup contains**

After a successful request for a service account's workspace membership, the Claude API answers with status 200 and a JSON record. In the example response, that record has `service_account_id` and `workspace_id` for the two IDs, `workspace_role` for the role (shown as `workspace_admin`), `implicit` (shown as `true`), `created_by_actor_id`, and a `type` of `"service_account_workspace_member"`. The object is called `BetaServiceAccountWorkspaceMember`, and it is the return type of the beta Get Service Account Workspace Member endpoint.